**Do delegated agents get separate sandboxes?**

*My mental model of delegation is that each helper spins up its own machine and session. Is that how Claude Managed Agents does it? Would I be juggling several environments?*

No, it is one session and one machine. In a multiagent session of Claude Managed Agents (beta), a coordinator agent delegates work to other agents, called subagents, without leaving the session you created. The coordinator and every subagent share the same container and the same filesystem, so a file that one of them writes is on the disk the others use.

The separation is in the conversation. Each agent runs in its own thread, an event stream with isolated context, so agents share files while keeping separate conversation histories.